**"+Create key" for the Claude Compliance API**

The "+Create key" button creates an access key for the Claude Compliance API in a Claude Enterprise organization. It sits under Keys on the Organization settings > API page. The scope available depends on the role of the person clicking it. The Primary Owner can create a key that covers every linked organization, while Owners can create keys limited to their own organization.